Claude can be switched on in a Slack channel where it had been off, or switched off where it had been on, simply because a Terraform apply cleared the channel's stored on/off value and left it to be inherited. The documented way to avoid either result is to state the value you want. In the Anthropic Terraform provider, that value is `enabled`, inside the `settings` argument of the Claude Tag resource `anthropic_beta_claude_tag_slack_channel`.

```terraform
settings = {
  enabled = false
}
```